**`handle_item()` as the entrypoint of a per-session image with memory stores**

`handle_item()` on `EnvironmentWorker` services one already-claimed work item in self-hosted Claude Managed Agents. With one container per session and memory stores attached, build the image around it in place of `ant beta:worker run`, and keep `ant beta:worker poll --on-work` (or the SDK poller) on the host. Wire signals to cancellation so a stopped container still uploads. A Python entrypoint:

```python
import asyncio, contextlib, signal
from anthropic import AsyncAnthropic
from anthropic.lib.environments import EnvironmentWorker


async def main() -> None:
    async with AsyncAnthropic() as client:
        task = asyncio.create_task(EnvironmentWorker(client, workdir="/workspace").handle_item())
        loop = asyncio.get_running_loop()
        for signum in (signal.SIGINT, signal.SIGTERM):
            loop.add_signal_handler(signum, task.cancel)
        with contextlib.suppress(asyncio.CancelledError):
            await task


asyncio.run(main())
```